**Q: Hi all! We're a Claude Enterprise org and our identity provider provisions some of our RBAC groups. A new teammate needs to be in one of those groups, and I was hoping to just add her with a quick Claude API call. Will that work?**

It won't. When an identity provider provisions an RBAC Group, the group has source type `"scim"`, and the Claude API cannot modify the membership of such a group. That rules out Add RBAC Group Member (`POST /v1/organizations/rbac_groups/{rbac_group_id}/members`) for your case, even though your organization is on Claude Enterprise and therefore has access to the RBAC Groups API. Check a group's source type before scripting additions, because `"scim"` groups are excluded.